**Q: Can regular members put a skill in front of the whole company in Claude, or is that owners only?**

Regular members can, through publishing. In a Claude Team or Enterprise organization, any user can publish a skill to the organization when the **Publishing** setting is on, and a published skill appears in the organization library. Owner approval is required when Publishing is set to "Requires review." Whether recipients can remove a published skill isn't fixed; it depends on how an owner offers it, with Default access options of Available to install, Installed by default, Not available, or Required. This route is separate from owner-provisioned skills, which only owners can upload.